The Zoho Solo MCP connector, which lets AI assistants manage business operations using natural language, can create, update and manage business records and activities. This ability comes with a condition. The Zoho Solo listing in the Claude marketplace states it this way: "With the required permissions, it can create, update, and manage business records and activities."